Attaching one or more files to a page's file-input element through Anthropic's beta Messages API takes two things. The first is a `target` given as an element reference of type `BetaBrowserRefTarget`, since no other kind of target is accepted. The second is `paths`, `document_ids` or both, because omitting both is not allowed. A `tab_id` can be added but is not needed. The browser tool that accepts this input is `file_upload`.

```json
{
  "target": {"type": "ref", "ref": "ref_7"},
  "paths": ["photo.png", "notes.txt"]
}
```